**Hand-rolled HTTP client: which beta flag do I send?**

*First time calling Claude Managed Agents without an SDK. I want the live text preview. Is there some special header for it?*

Send the beta header `managed-agents-2026-04-01` on requests that use event deltas, the beta feature that streams an agent's response text while it is being generated. Beta headers give access to features before they become part of the standard API.

Leaving it out produces an error that can mislead you. The session thread endpoints are beta-gated, so they don't exist for a request that carries no managed-agents beta header, and the stream URL returns 404. A wrong path or a wrong ID returns 404 too.

The header alone doesn't start previews. Each stream connection also opts in with the `event_deltas[]` query parameter.